Workload Authorization Grant (WAG) is an open standard for agent access that is proposed as an IETF draft, according to Anthropic's announcement of December 8, 2026. Engineers from five companies co-authored it: Anthropic, Defakto, Okta, OpenAI, and Ping Identity. Its foundation is OAuth, which Anthropic describes as the standard most apps already use to grant access.